A wine list comparison agent runs on a cloud server, with a small admin panel listening on `localhost` next to the browser. The team has an allowlist of restaurant sites and considers the panel out of reach.

With the browser toolset in the Claude Python and TypeScript SDKs (beta), that allowlist is a URL policy, and it checks only `navigate` URLs. A link Claude clicks or a redirect can still lead the browser to loopback (`localhost`, `127.0.0.1`), to private network ranges, or to link-local addresses such as the cloud metadata address `169.254.169.254`.

Egress rules on the container can block the link-local and private addresses. Loopback is different: rules enforced outside the container can't block it. The team should intercept requests in the driver using the policy's rules and isolate the browser host in a dedicated container or VM for each session.